**One-request injection**

Injection is content appended to a user turn for one request only, such as a reminder, a status line or a token count, and then removed or rebuilt on the next request. The Claude API treats that removal or rebuild as an edit to an already-sent message. On models with preserved thinking, including Claude Fable 5.2, Sonnet 5.5+ and Claude Haiku 5.5, each `thinking` block's `signature` records every message before it. Blocks produced after the injected turn therefore become invalid once the injected text disappears or changes.